Monday's Terraform run for a used-textbook exchange ends before showing a single planned change:

```text
the configured credentials belong to organization 11111111-..., but the
provider is pinned to organization_id = 00000000-...; refusing to plan or
apply. Use credentials for that organization or update organization_id
```

The message comes from the Anthropic Terraform provider's organization pin. Ahead of any plan or apply, the provider confirms that its credentials belong to the organization named by `organization_id` in the provider block, and it halts on a mismatch.

One of the two sides is wrong. If the pinned ID is the intended organization, the engineer supplies credentials for it, checking for a stray `ANTHROPIC_API_KEY`, which outranks `ANTHROPIC_PROFILE` and the active profile. If the credentials are right, she updates `organization_id`. Switching organizations needs care: if the plan would create a resource again, applying it leaves the original outside Terraform.